Oscar, a hobbyist programmer, has a pandas table of news articles with their vectors ready and was about to insert the rows one at a time into a collection still holding yesterday's test records. The March 2024 Claude Cookbook tutorial on RAG with Claude and MongoDB lays out data ingestion as four operations: connect to the database and collection, clear the collection of existing records, convert the DataFrame into dictionaries, and ingest the dictionaries with a batch operation.

Once connected, with `collection` pointing at the PyMongo collection and `combined_df` holding the articles, the remaining three steps in Python are:

```python
collection.delete_many({})
combined_df_json = combined_df.to_dict(orient="records")
collection.insert_many(combined_df_json)
```

The first line deletes any records already in the collection so that Oscar starts fresh, which means his old test data is removed.